**The `api_key:` argument of `Anthropic::Client.new` (Ruby)**

`api_key:` is the keyword argument that hands an explicit API key to the Anthropic Ruby SDK client:

```ruby
require "anthropic"

client = Anthropic::Client.new(api_key: "your-api-key")
```

It is meant only for cases where a specific key must be injected into the client. Otherwise, and especially for local development, the better choice is `Anthropic::Client.new` with no arguments, which resolves credentials from the environment through `ANTHROPIC_API_KEY`, `ANTHROPIC_AUTH_TOKEN` or an `ant auth login` profile.